Scattered across three constants files in a dental-lab ordering system are the pieces that define its coding helper: a label, the model to use, a paragraph of instructions and a list of abilities. The developer wants them gathered into one stored definition.

In Claude Managed Agents (beta), that definition is the agent. The Java SDK's `AgentCreateParams` builder takes `.name(...)`, `.model(...)`, the `.system(...)` prompt and tools through `.addTool(...)`, and the built params go to `client.beta().agents().create(...)`:

```java
var agent = client.beta().agents().create(AgentCreateParams.builder()
    .name("Order System Helper")
    .model(BetaManagedAgentsModel.of("claude-opus-5-6"))
    .system("You help maintain a dental-lab ordering system.")
    .addTool(BetaManagedAgentsAgentToolset20260401Params.builder()
        .addConfig(BetaManagedAgentsWebFetchToolConfigParams.builder().enabled(false).build())
        .addConfig(BetaManagedAgentsWebSearchToolConfigParams.builder().enabled(false).build())
        .build())
    .build());
```

Agents are persistent, so this call belongs in setup. The application stores the returned agent ID and passes it to later sessions instead of creating an agent per request.